**All the Claude API tutorials I've followed use the plain `Anthropic()` client. Must I relearn things for Claude Platform on AWS?**

Very little. Treat Claude Platform on AWS as first-party: Anthropic operates it, and the API surface matches with same-day parity, subject to per-feature exceptions. Once built with a region and workspace ID, the client (`AnthropicAWS()` in Python) is used just like `Anthropic()`, with bare model IDs such as `claude-opus-5-6`.

Managed Agents has three differences:

1. A session runs autonomously, with no user events, for at most 6 hours before it needs reauthentication; any user-role event continues it.
2. Sessions on self-hosted environments cannot attach memory stores and are rejected at session create. Cloud environments attach them as usual.
3. Self-hosted workers use IAM/SigV4 or an AWS Console API key plus the `AnthropicSelfHostedEnvironmentAccess` managed policy. Console-generated environment keys don't work.